**`effortLevel` in managed settings**

`effortLevel` placed in Claude Code managed settings acts as a default, not a lock. Claude Code applies it at the settings step of the effort resolution order, which ranks below a level picked in the session and below the launch flag. Users can therefore still change the level with `/effort` or `--effort`.

```json
{
  "effortLevel": "medium"
}
```

To hold users at or below a given level, set `maxEffortLevel`.